# Following validation results through a review: a timeline

The Prior Authorization Review skill in Anthropic's anthropics/healthcare GitHub repository begins with a subskill called Intake & Assessment. This timeline traces how its instructions to Claude carry early checks forward to the draft recommendation, which still needs human review.

**Step 1.** Claude collects the request, including member information, CPT/HCPCS procedure codes and ICD-10 diagnosis codes.

**Step 2.** Calls to three MCP connectors run at the same time: NPI (provider verification), ICD-10 (diagnosis codes) and CMS Coverage (coverage policy search). The stated reason for concurrency is the time it saves.

**Step 2b.** Procedure codes are handled one after another. Each CPT/HCPCS code is checked against the CMS Fee Schedule with WebFetch. Although no MCP connector exists for this check, it is mandatory and may not be skipped.

**When validation fails.** Claude stores the failure status, covering `provider_verified` and code validity, so that Step 5 can use it.

**During clinical extraction.** The approach is policy-aware, so Claude concentrates on the clinical data that the coverage policy's criteria call for.

**Before any decision.** Claude reads `rubric.md`, the skill's configurable decision logic. Enforcing decision policy is marked critical: the rules and evaluation order in `rubric.md` apply, and outdated or hardcoded logic does not.

**Step 5.** The stored validation status is checked against the `rubric.md` rules. Provider verification status has to be taken into account in calculating the recommendation. Under `rubric.md`, invalid ICD-10 or CPT/HCPCS codes result in an automatic PENDING, which requests code clarification or a corrected submission.